**Which inputs does the Claude API's Archive Workspace call need?**

*New to this API. When I archive a Workspace, where does the ID go? In a JSON body? And do I have to send a version header?*

The ID goes in the URL. The Claude API's Archive Workspace endpoint, `POST /v1/organizations/workspaces/{workspace_id}/archive`, has a single path parameter, `workspace_id`, which is a string identifying the Workspace to archive. You substitute the value directly into the path, for example `/v1/organizations/workspaces/wrkspc_01AbCdEfGhJkLmNpQrStUvWx/archive`.

As for the version header, `anthropic-version` is accepted as a string and is optional for this endpoint. If you choose to send it, it looks like this in curl:

```bash
-H 'anthropic-version: 2026-10-21'
```